**Precedence within the Claude Code managed tier**

The managed tier of Claude Code settings has its own ranking: server-managed settings, delivered from Anthropic's servers, come above endpoint-managed settings, which are deployed to devices by MDM, registry policies or managed settings files. By default, Claude Code selects one managed source by rank and reads keys from it. Per-key exceptions exist, such as cross-source lock keys. An organization that wants all of its sources applied has the alternative of composing every managed source.